An IT team at a logistics company is building an internal access portal. They want it to show which permission bundles exist in their Claude Enterprise (claude.ai) organization, and they hope to add an edit button beside each one.

The viewing half fits the Admin API's custom-role endpoints under `/v1/organizations/rbac_roles`. A custom role is a named set of permissions, either defined in claude.ai organization settings or provisioned by Anthropic. The endpoints catalog the organization's own roles and the permissions that each one grants.

The edit button is not possible, because custom roles are read-only through the API. The portal can list roles, fetch one and show its permissions, then direct administrators to organization settings at `https://claude.ai/admin-settings`, where custom roles are managed. These endpoints exist only for Claude Enterprise; Claude Console organizations cannot call them.